**Reading a Claude tool loop upward from a model run**

Suppose a trace shows one model run, an INTERNAL `anthropic.model_request` span, beside a server-tool span such as `anthropic.tool_use web_search`. Their parent is the Claude API's SERVER span `anthropic.messages.create`. Above it sits the Claude SDK's CLIENT span with the identical name, then the SDK's INTERNAL `anthropic.messages.tool_runner` span, and at the top the span your application opened. This full OpenTelemetry chain appears only when SDK tracing is active and a telemetry destination, an OTLP endpoint registered in the Console, receives the API's spans. Both halves are beta features, so names can change, and the API half is limited to the Claude API.